How much content will the moderation system have to review? That question belongs at the start of model selection for Claude content moderation, because data size matters to the choice. Consider a community forum whose every comment passes through the Claude API before it is judged safe or unsafe, run by a team that worries about the bill. Such a team is well served by a smaller model, and the cost-effective option that Anthropic names for this situation is Claude Haiku 5.5.